An agency's telemetry collector can receive data straight from the Claude pane that Office shows on each user's device. For that to work, users' networks need a path to the collector, and the collector has to accept cross-origin requests from the Claude for Government host, because that host is the origin of the Claude for Microsoft 365 add-in (early access in Claude for Government). These requirements apply when a **Telemetry endpoint** is set.